**Q: `automatic3pImport` has been in our Claude Desktop profile since long before this outage. It's harmless to leave it there while bootstrap is off, isn't it?**

It isn't harmless. If your organization uses the Enterprise Admin Console and you're building a temporary profile with `bootstrapEnabled` set to `false`, remove `automatic3pImport` from the profile's `claudeAiImport` value, even if the profile had that setting before the outage. On Windows, also remove the setting from the registry.

If the setting stays on, Claude Desktop can repeat the automatic import. Scheduled tasks that users deleted can then return and run.